A wedding florist keeps hundreds of pictures of her arrangements in a photo library. A couple has asked to see a handful of her autumn bouquets together on one sheet, and she does not want to send a string of separate files.

Photo Album Builder, a plugin made by MegaScenes and listed in the Claude plugin marketplace, fits this job. It helps the user pick between 2 and 14 photos from their library and then exports those photos as one finished album sheet. The sheet can be laid out as a grid or as a strip, and the result is saved in the user's MegaScenes account.

For the florist, that means choosing, say, nine bouquet photos, selecting the grid layout, and finding the single album sheet in her MegaScenes account afterward. A selection of twenty photos would exceed the 14-photo limit.